Priya runs marketing for a furniture retailer, and every seasonal update means an afternoon of clicking through admin screens to change pages and swap images. Her site's content lives in Agility CMS, and she wonders whether she could simply describe the changes she wants.

The Agility CMS connector, listed in the Claude marketplace on claude.com, is meant for this. It is an MCP server, a set of tools that an AI assistant can call, and it gives the assistant authenticated access to the user's Agility CMS instances. Through it, developers and marketers can model content, author pages, publish updates and manage media in natural language. Priya would choose "Add to Claude" on the listing, authenticate with her existing Agility account, and then state her updates in conversation instead of working through the admin screens.